Lucía plans weddings and has a fixed routine for building vendor timelines. She would like Claude to learn that routine, but she has never edited a configuration file and has no wish to start.

In Claude apps, the "skill-creator" skill handles this. Skills are folders of instructions, scripts, and resources that Claude loads when needed, and skill-creator is itself a skill that gives interactive guidance for building a new one. With it, Claude does four things:

1. Asks about the user's workflow.
2. Generates the folder structure.
3. Formats the SKILL.md file.
4. Bundles the resources needed.

Anthropic says no manual file editing is required. Lucía's part is to answer Claude's questions about how she puts a timeline together.